Does any endpoint still respond normally while the Compliance API is off? As a rule, no: all of them return the 400 `invalid_request_error` whose message is "Compliance API is not enabled for this organization". One kind of organization retains a specific set of working endpoints during the time its parent organization has the Compliance API off. That is a linked Claude Console organization with Enterprise Frontier Safeguards.